**Q: Follow-up messages return a 400 after Claude does a web search. The first request works. Our database column truncates long strings, if that matters.**

It matters. Every result from the web search tool has an `encrypted_content` field, and the Claude API decrypts it on later requests to put the search results back into Claude's context. A missing or altered value makes the request fail with a 400 validation error, and a truncated string is an altered one.

Save the assistant's content blocks in full and resend them exactly as they arrived. In this Python sketch, `body` is the parsed JSON of the Messages API response:

```python
messages.append({"role": "assistant", "content": body["content"]})
messages.append({"role": "user", "content": "Which of those sources is newest?"})
```

Widen the column so that nothing is cut.